**`TOOL_LIBRARY` in "Tool search with embeddings"**

`TOOL_LIBRARY` is the Python list of tool definitions that the Claude Cookbook recipe "Tool search with embeddings" (published November 24, 2025) searches through. It holds 8 demo tools in two domains, Weather and Finance. Every entry is a JSON-style object with three keys: `name`, `description` and `input_schema`. The schema has type `"object"` and contains `properties`, which describes each parameter, and `required`, which lists the mandatory ones. One entry looks like this:

```python
{
    "name": "get_timezone",
    "description": "Get the current timezone and time for a location",
    "input_schema": {
        "type": "object",
        "properties": {
            "location": {
                "type": "string",
                "description": "City name or timezone identifier",
            }
        },
        "required": ["location"],
    },
}
```